The maintainer of an open-source note-taking tool has users on Macs, Windows PCs and Linux machines. She is packaging her local server as a one-file install and wants to state which systems and which app versions it supports.

That information belongs in the `compatibility` block of `manifest.json` in an MCPB bundle, which is a local MCP server packaged with its runtime. The block declares a Claude Desktop version range and the supported platforms. The example in the `build-mcpb` skill from Anthropic's mcp-server-dev plugin reads:

```json
"compatibility": {
  "claude_desktop": ">=1.0.0",
  "platforms": ["darwin", "win32", "linux"]
}
```

Here `claude_desktop` holds the version range `>=1.0.0`, and `platforms` is an array of three identifiers: `darwin`, `win32` and `linux`. Those three cover her Mac, Windows and Linux users.